**Do I need to strip `resumption` before counting tokens?**

*My wrapper deletes the field before calling Claude's token counting endpoint. I was worried it'd be rejected, or that counting would burn the token.*

Drop that step, because neither worry applies. The token counting endpoint accepts `resumption` from the Resumable Messages beta:

```json
"resumption": { "type": "enabled", "token": "Er0BCkYIBxgC..." }
```

The count it returns includes the incomplete block, meaning the one that was unfinished when the turn paused. Your resumption token stays usable afterward, so the same value can go on the real resuming request. If you rely on the SDK's automatic resuming elsewhere, note that it doesn't apply to token counting.